`reason_code`, found at `evaluation.evaluated_permission.reason_code` on a Claude Managed Agents tool-use event, records why the server denied a call to a tool with the `auto` permission policy. For these denials, marked `evaluated_permission === 'deny'`, the code is `'high_risk'` or `'indeterminate'`. Whichever code appears, the call stays out of the `user.tool_confirmation` flow, so the client has no decision to send. The agent gets an error tool result and the session keeps running.

```ts
// TypeScript: reason for a server-side denial under `auto`
event.evaluation.evaluated_permission.reason_code // 'high_risk' or 'indeterminate'
```